Knowing a Claude model's batch input rate is enough to work out its batch output rate, because the second is five times the first for each model in the price table. An input rate of $2 per million tokens, as on Claude Opus 5.6, pairs with $10 for output. Rates are written in dollars per MTok (one million tokens) and amount to 50 percent of standard API prices. The discount covers all usage on the Message Batches API, which processes Messages requests asynchronously.